`thread_continue_in_flight` is one of three errors that trigger an automatic replay in the Anthropic SDK helper for message threads, a Claude Messages API beta that stores a conversation on the server for a short time. The other two are `thread_already_continued` and `thread_not_found`. On any of them, the helper takes the full conversation that it keeps in memory and sends it again. It does this once. The helper exists in releases such as Python `anthropic` 2.2.0 and TypeScript `@anthropic-ai/sdk` 1.2.0 or later.